`hiring_decision.md`, the sample hiring report in anthropics/claude-cookbooks, models runway after hiring in two cases for the fictional TechStart Inc. The conservative case assumes no revenue growth and gives 32.9 months. The second case is a month-by-month projection from July to December 2024 in which revenue compounds at 15% month over month. Its table tracks revenue, net burn (gross burn minus revenue) and cumulative cash, and the report uses it to locate the break-even point. All values are sample data.